When building your own retry after a Claude refusal, you resend the same request to a permitted fallback model and attach the credit token from `stop_details`, so that cached content is billed at the read price. One request setting can't accompany the token. Under the Messages API's fallback credit beta (`fallback-credit-2026-07-01`), the setting that the token-bearing retry is not allowed to include is `fallbacks`.